A `2xx` status, such as 200 or 204, is how a handler acknowledges a Claude Managed Agents (beta) webhook delivery. Every other response counts against the endpoint, though not all in the same way. Anthropic never follows redirects, so a `3xx` disables the endpoint immediately, on the first attempt, with the reason `auto-disabled: endpoint URL returned a redirect (3xx)`. Other failures are retried. A Python Flask handler can acknowledge with an empty body:

```python
return "", 204
```